The model-update skill in Anthropic's anthropics/financial-services repository has a third step named Revise Forward Estimates. Its table shows the old estimate, the new estimate and the change for revenue, EBITDA and EPS (earnings per share), once for the current fiscal year and again for the next fiscal year. Claude is then asked to state which assumptions are changing and why, writing the revenue growth rate and the margin assumption as old → new with a reason. Any new items, such as restructuring charges or one-time gains, are listed as well.